**Edits to the hostnames an organization allows in Claude Science**

An organization can keep a list of allowed hostnames for the standalone Claude Science desktop app, and that list governs members during the time the organization manages the allowlist. A change to those hostnames is recorded in the Compliance API activity feed at `GET /v1/compliance/activities`. It is reported as an entry in the `updates` array of a `ClaudeOrganizationSettingsUpdated` activity, and the entry's `type` is `claude_science_network_allowlist_changed`.